Trying Claude Code in an isolated container without writing any configuration takes VS Code, its Dev Containers extension, and a clone of the `anthropics/claude-code` repository. With the clone open in VS Code, a prompt offers **Reopen in Container**; the Command Palette entry **Dev Containers: Reopen in Container** does the same job. Wait for the container build to finish, open a terminal using `` Ctrl+` ``, and type `claude`, which handles sign-in and starts the session. The environment you end up in is Claude Code's reference dev container.